**Can the Python Agent SDK regenerate the system prompt for each request? I assumed a session is stuck with the one it started with.**

It can. A session records its system prompt on the first request and reuses that recorded copy, but the optional `snapshot` field lets you opt out. Set `snapshot` to `False` and the system prompt is rebuilt on every request. The field exists on `SystemPromptPreset`, which selects Claude Code's preset prompt, and on `SystemPromptCustom`, where it applies to your own `prompt` text. You need `claude-agent-sdk` v0.2.153 or later.

```python
from claude_agent_sdk import ClaudeAgentOptions

options = ClaudeAgentOptions(
    system_prompt={
        "type": "preset",
        "preset": "claude_code",
        "snapshot": False,
    },
)
```